Two developers at a ticketing startup have a demo due soon. They want an assistant that helps fans buy seats and another that helps sellers run their business, and they would prefer not to begin from an empty project.

The anthropics/commerce-agents repository is Anthropic's blueprint for building commerce agents on Claude. According to Anthropic's September 2, 2026 guide to commerce agents, it contains the harnesses, patterns and guardrails an engineering team needs to get a commerce agent running in days.

The repository includes reference implementations of two agents, a shopping agent and a merchant agent, for retail, travel, telecom and ticketing platforms. Ticketing is one of those four, so the developers can study the shopping agent for the fan-facing side and the merchant agent for the seller side.